Fatima's team owns a rack of build machines and wants its agent's sandbox to run there. The team already uses Claude Managed Agents from Ruby, and she also wants the agent to have memory in that setup and wants to configure its web search.

The feature that fits is self-hosted sandboxes in Claude Managed Agents. The Anthropic Ruby SDK added support for them, along with sandbox helpers, in version 1.42.0 (2026-05-19).

Her other two requirements came three months later. Version 1.65.0 (2026-08-19) added Managed Agents web search config and self-hosted sandbox memory. Version 1.42.0 is enough for the sandbox itself, but memory for a self-hosted sandbox is a separate addition, so Fatima should upgrade to 1.65.0 or later to get the sandbox, the memory and the search configuration.